**README for a legacy quiz script that runs on Claude Opus 4.5**

*What it does.* The script asks a multiple-choice question through the Claude Messages API with the `ant` CLI. It uses a prefill, an `assistant` message placed last, to fix how the response starts.

```bash
ant messages create <<'YAML'
model: claude-opus-4-5-20251101
max_tokens: 1
messages:
  - role: user
    content: "What is Latin for ant? (A) Apoidea, (B) Rhopalocera, (C) Formicidae"
  - role: assistant
    content: "The answer is ("
YAML
```

The YAML body can be replaced by `--model`, `--max-tokens` and one `--message` flag per message, in order.

*Output.* The `text` value is `C`. The prefill ends at the opening parenthesis so that Claude Opus 4.5 writes the letter first. Only the continuation comes back, and the caller joins it to the prefill for the full text. Longer answers need a higher `max_tokens`.

*Known limits.* Prefills work only on Claude 4.5 and earlier models that aren't retired on the platform in use. On Anthropic-operated platforms, Claude Opus 4.5 is deprecated, and Claude Sonnet 4.5 is retired, so all requests to it fail. Partner-operated platforms set their own schedules. The recommended replacements for both models don't accept a prefill.

*Moving on.* Remove the `assistant` message, ask for only the letter in the system prompt, and raise `max_tokens`. Then pick a model by task. Claude Haiku 5.5 suits fast, cost-effective work, and Claude Sonnet 5.6 balances speed and intelligence. Claude Opus 5.6 is the recommended default for most work, including complex agentic coding. Claude Fable 5.2, at 2x Opus 5.6 pricing, is for the hardest long-running agentic and research tasks. Opus 5.6 and Fable 5.2 require 30-day data retention unless the organization qualifies for zero data retention (ZDR).